**Q: We're setting up the Enterprise Search plugin for Claude. Which of our tools should we hook up first, and does it matter how many we connect?**

The plugin's listing in the Claude marketplace recommends starting with chat, email and cloud storage. After those three, it suggests adding your wiki, project tracker and CRM as needed. The number does matter: in the listing's words, "The more MCP sources you connect, the more complete your results." MCP sources are the connected company tools that the plugin searches. Claude breaks each question into targeted searches across every connected source, so each tool you add becomes another place where the answer can be found.